Turning a requested URI like `file://documents/{name}` into document text takes three steps in one example MCP server: pull the name out with a regular expression, reject anything that fails to match, and return the loaded text as `{ contents: [{ uri, mimeType, text }] }`. The rejection is an error with the message "Invalid URI format". This is the handler given to `server.registerResource()` in the Node/TypeScript guide of Anthropic's mcp-builder skill, which applies only to projects already on v1 of the TypeScript SDK.

```typescript
const match = uri.match(/^file:\/\/documents\/(.+)$/);
if (!match) {
  throw new Error("Invalid URI format");
}
const content = await loadDocument(match[1]);
return { contents: [{ uri, mimeType: "text/plain", text: content }] };
```